Mei's OAuth client was registered months ago with a redirect path that isn't `/oauth/callback`, and she would rather adjust her testing tool than change the registration. The MCP Inspector web client allows that. Under **Client settings** in the header, **OAuth Redirect** has a **Callback path** field: the path that the authorization server redirects back to. The default is `/oauth/callback`. Mei enters the path her registration lists, and the resulting redirect URI appears beneath the field, where she can compare it with the registered one.

A teammate has a different need: his authorization server can accept a URL as the client's identity. The same dialog covers this with **OAuth Client ID Metadata Document** (CIMD), a URL that the Inspector uses as its client ID with authorization servers that support CIMD. Both settings are shared by every server.